Some Claude Platform features have to store data to function, among them the Batch API, the Files API, and Claude Managed Agents sessions. A zero data retention organization shouldn't expect its per-Workspace retention choice to govern them. A Workspace's API requests and responses are what fall under the Claude Console's Workspace data retention setting.